**Briefing: How Far Claude Code Has Spread at PwC**

*Subject.* Adoption of Claude Code at PwC (Pricewaterhouse Coopers), as reported in Anthropic's customer Q&A with PwC partner Ussama Baggili, who leads legacy and mainframe modernization at the firm.

*Training.* The Q&A reports that a 30,000-person training rollout was underway across PwC. It also covers one session of about an hour in which 400 leaders and consultants used Claude Code to draft proposal responses, draft functional and technical specs, and build apps.

*Tools for leaders.* Baggili's team built what he calls essentially an executive assistant inside Claude Code. He said the team had started providing it to leaders at the firm, with the aim that they use it across the organization.

*Stated next step.* When Anthropic asked what comes next, Baggili said the idea was becoming global. He framed the future as an open question, asking how to keep the effort going and adding: "How do we take this across all of our offerings for our 400,000 people and repeat the success we are witnessing in the US?"

*Keeping the numbers apart.* Three figures describe different things:

- **400** is the number of people trained in the single session.
- **30,000** is the size of the training rollout, which was in progress and not described as finished.
- **400,000** is the number Baggili gives for PwC's people, whom he wants the approach to reach. It marks the scale of the question he raised, not a count of people trained.